Logs from a dependency-upgrade bot at a furniture retailer show its main model asking a second model for guidance more often than it got an answer. The developer wonders whether that ever happens elsewhere. It happened in Anthropic's own measurements of the advisor pattern on Claude Platform, where an executor model does the work and consults an advisor model.

On Anthropic's internal agentic-coding benchmark, a Claude Opus 5.5 executor with a Claude Fable 5.1 advisor requested 1.39 consultations per attempt and received 1.35. The earlier pairing, with a Claude Opus 5 executor, averaged about two per attempt. In 279 attempts of the Claude Opus 5.5 pairing, the advisor was turned away under load, and those attempts were re-run. Attempts whose consults timed out were kept. The retailer's developer can count requested and received consultations separately and plan for attempts that go without advice.